In a large monorepo, frontend developer Sofia wrote a very long `CLAUDE.md` inside the `web/` subdirectory. Claude Code follows the rules near the top, while those at the bottom seem not to exist.

The explanation is a per-file size limit on instruction files that load on demand, meaning a subdirectory `CLAUDE.md` or a rules file such as a path-scoped rule. When such a file is over the limit, Claude receives only its start. That portion ends with a note telling Claude to read the rest with the Read tool, and until Claude chooses to do so, the later instructions aren't in its context.

Sofia recalls that the file once worked, which fits: before v2.1.309, Claude Code didn't apply this limit to on-demand files. She should trim the file or move part of it into rules files.